When a founder building on Claude Managed Agents has something new to review, a link straight to that object should already be in the conversation. A list page alone is not enough, because deep links into the platform.claude.com Console work and can open the exact agent, session or deployment that has just become reviewable. This rule of pasting such links proactively, each time something is ready, is given to Claude by `cma-api.md`, the CMA API reference of the launch-your-agent skill for Claude Code.